Seeing the cost of a job before it starts is possible for adaptation, augmentation, translation, localization, generation and training, the operations that spend credits on an Adaption account. Claude can display that cost ahead of launch because all of these credit-spending tools have an estimate mode. The mode is built into the Adaption plugin, listed in the Claude marketplace for dataset preparation and fine-tuning.